**Why does Share only give me a link on this Claude plugin?**

*I added a great plugin from a marketplace and assumed anything in my plugins list could be passed to my teammates. The Share button won't let me add names.*

That assumption is the problem. In the Claude apps, on a Team or Enterprise plan, you can share only a plugin that you created or uploaded yourself. A plugin you added from a marketplace doesn't qualify, and neither does one that your organization provides. You may still see **Share** on those plugins, but there it does less: it only copies a link to the plugin's page or shows who has access.